An email-triage product makes all of its Claude calls from one back-end service. Its developer notices that a customer's token expired yesterday, yet today's requests were still charged to that customer, and he wants to know whether something is broken.

Nothing is. Linked billing, part of Claude Platform OAuth (a Beta Service), starts in a mode called operator-only authentication. In this default, your operator service account can bill any linked customer without presenting the customer's OAuth access token. The request names the customer's user profile, the record on your side that their Claude organization is linked to, and sets `bill_to: "user_profile"` in `billing_policy`. Since the customer's access token isn't involved, billing continues after that token expires. When every request that bills a customer comes from your own back end, per-customer credentials aren't needed.